Farid keeps an internal service's password on the gateway machine for his team's Claude Code sessions. He is about to have a session call a debugging endpoint that echoes back whatever it receives, and he asks whether the password still stays local.

The self-hosted Agent Proxy doesn't send Anthropic the credentials of its own cloud identity. It also doesn't send a secret from its secrets file, or a Google Cloud ID token that it creates, when the entry's `allowed_hosts` includes no Anthropic host.

Farid's endpoint falls under the exception. If a service repeats one of these credentials in a response to the session, or a call that uses the proxy's cloud identity returns one, the session reads it. What a session reads can reach Anthropic, such as in its transcript. Farid picks an endpoint that doesn't echo credentials.